Copying an existing environment definition as the starting point for a self-hosted one calls for some deletion. In Claude Managed Agents (beta), neither `networking` nor `packages` applies when an environment is self-hosted, so both come out of the copy. What remains of `config` is one key and one value:

```json
{"type": "self_hosted"}
```

That bare object is the correct `config` for an environment of `type: "self_hosted"`.